Renata manages a community theater and has twelve months of ticket exports, plus a board meeting that needs a summary. She has used chatbots for quick questions, but she wants a finished file she can present.

Anthropic's Claude product overview page describes Claude as "more than an AI assistant": a collaborator that can be put to work on real tasks, not just questions. The working pattern has three parts. Renata points Claude to the files and tools she wants it to access. She gives it a goal or outcome in plain language, the way she would tell a colleague. Claude then gets to work and can produce real files such as documents, spreadsheets and slides. Renata's part comes at the end, when she reviews the file, edits it and signs off on it.